**Getting the results of a Message Batch**

To read what happened to the requests in a Message Batch, a developer using the Claude API needs the batch's ID. That string goes into the URL path as the parameter `message_batch_id`, and the path ends in `/results`. The complete call is a GET request to `/v1/messages/batches/{message_batch_id}/results`, the endpoint named Retrieve Message Batch results.